An answer to "What is our company's remote work policy?" might draw on a SharePoint document, a Slack conversation, a Gmail thread and a file in Google Drive. Claude can look through every one of those tools that is connected, combine the findings into a single response, and cite where the information came from. To get this behavior, ask the question in the "Ask Your Org" project, which is the enterprise search feature for Team and Enterprise plans.